**Hermoso SEO & AI Search: An Overview**

Hermoso SEO & AI Search is a plugin listed in the Claude marketplace. SEO stands for search engine optimization, and the plugin's name pairs it with a second concern, AI search. The listing accordingly sets out two goals for a website: being found in search engines and being named in the answers that AI assistants give. The user pursues both from within Claude.

The first group of capabilities in the listing concerns seeing where a brand stands. Hermoso SEO & AI Search is described as showing whether AI assistants name a brand, cite it or recommend it. The check is tied to a particular set of questions, the ones that the brand's buyers ask. Alongside this brand-level view, the listing offers a page-level one: the plugin can audit any page, and the audit covers both search and AI answers.

A second group of capabilities concerns research and writing. According to the listing, the plugin researches keywords, and it writes four kinds of material: llms.txt, structured data, briefs and blog posts. Publication carries a condition, which is that briefs and blog posts are published after the user approves them.

Taken together, the listing describes a plugin that both examines a website's visibility and produces material for that website, with search engines and AI answers as the two places where the site is meant to appear.